**Stop sharing and Delete on a former member's item page**

Stop sharing and Delete are both available on the page of an item that a former member of a Claude Team or Enterprise organization shared. An Owner reaches that page by opening the item from the Inventory tab of Plugins & skills, or from the Plugins page, in Organization settings. This route is an alternative to selecting Review in the notice about former members and working through the list of people.